# Pairing conversation: picking and packing sandboxes on Kubernetes

Two engineers are midway through a database restore of self-hosted Claude Managed Agents and have not yet restarted the sandboxes.

**Ines:** Do we have to export every session's `/workspace`?

**Tom:** No. This is a restore, so only sessions created since the backup can lose their files. If we were redeploying 0.16.x or earlier, creation time wouldn't matter, and everything that ran after the upgrade would be exposed.

**Ines:** Then I need creation times next to session IDs.

**Tom:** One query gives both. Put the environment's namespace after `-n`:

```bash
kubectl -n cma get sandboxclaims -o 'custom-columns=NAME:.metadata.name,SESSION:.metadata.labels.anthropic\.com/session-id,SANDBOX:.status.sandbox.name,CREATED:.metadata.creationTimestamp'
```

**Ines:** Which column names the thing that I exec into?

**Tom:** `SANDBOX`. On Google Kubernetes Engine it differs: you write `sandboxes` instead of `sandboxclaims` and take the value from `NAME`. Then run `tar` inside the `worker` container, producing one file for each session:

```bash
SANDBOX=<sandbox-name>
kubectl -n cma exec "$SANDBOX" -c worker -- tar -C /workspace -cf - . > "$SANDBOX.tar"
```

**Ines:** Done. I'll unpack it into my checkout and open it in my editor.

**Tom:** Hold on. Check the listing first with `tar -tf "$SANDBOX.tar"` to see that the expected files made it. An agent wrote that content, which makes it untrusted, so it belongs in an empty directory.

**Ines:** And the editor?

**Tom:** `git` must not run there, and that includes `git` launched through an editor or a shell prompt.